`/plugin install`, typed by a user on Claude Code v2.1.339 or later, runs a plugin's `headersHelper` command (which generates archive download headers) or its `command` source without a prompt in two forms, and shows it afterward. The first form is `<plugin>@<marketplace>`, typed or picked from the command's suggestion list, for the official marketplace or one declared in user settings, a `--settings` file, or managed settings. The second is a git address such as `owner/repo`, alone or after `--marketplace`.